Anthropic's Code Modernization Playbook opens by saying that IT and engineering organizations are "at a crossroads." It frames the situation as three choices. An organization can maintain its legacy systems or upgrade them. It can keep the lights on or allocate engineering resources to migrating its codebase to Python or Java. It can stay with a battle-tested monolith or begin the complex work of decomposing that monolith into microservices.